**New here. How do I get Claude to send my flight search function arguments that match my schema? I'm using Python.**

Turn on strict tool use in the Claude API by adding `"strict": True` at the top level of the tool definition, beside `name` and `input_schema`. With the Python SDK:

```python
client = anthropic.Anthropic()
response = client.messages.create(
    model="claude-opus-5-6",
    max_tokens=1024,
    messages=[{"role": "user", "content": "Search for flights to Tokyo departing June 1, 2026"}],
    tools=[{
        "name": "search_flights",
        "strict": True,
        "input_schema": {
            "type": "object",
            "properties": {
                "destination": {"type": "string"},
                "departure_date": {"type": "string", "format": "date"},
                "passengers": {"type": "integer", "enum": [1, 2, 3, 4, 5, 6, 7, 8, 9, 10]},
            },
            "required": ["destination", "departure_date"],
            "additionalProperties": False,
        },
    }],
)
```

When the stop reason is `tool_use`, the `input` of the `tool_use` block follows this schema and the tool `name` is valid. Here `destination` and `departure_date` are required, while `passengers` is optional and limited to the integers 1 through 10.